**Choosing an event prefix for a Claude Tag filter**

Filtering the Activity Feed for Claude Tag means swapping product terms for the feed's terms. A Slack workspace or channel is named "agent", as in `ccr_agent_deleted`. A Bundle is named "proxy profile", giving events that start with `ccr_agent_proxy_profile_`. Domain entries share a term with the hosts and paths that receive a Bundle credential: each is a "proxy rule", found under `ccr_agent_proxy_rule_`.